**Questions and answers: artifacts and the claude.ai account in Claude Code 2.1.275**

*What does the Artifact tool report after publishing or reading a page?*
In Claude Code 2.1.275, its publish and read results say who can open the page and what the owner's Share menu offers. On a first publish, the tool asks for a one-word tab icon, which replaces the earlier emoji favicon.

*Someone gave me edit access to a shared artifact. Is a second copy published?*
The tool's guidance was improved in this version so that Claude updates the shared artifact in place when you were given edit access, instead of publishing a separate copy.

*Will a routine stop to ask before updating an artifact?*
Scheduled runs and Run now runs save data to an artifact you can edit, and republish its page, without asking. Public artifacts, first publishes and deletes still ask.

*Why do skills from my claude.ai account appear in the terminal?*
Version 2.1.275 syncs the skills and plugins enabled on your account to terminal sessions signed in with it. To opt out, use `syncClaudeAiSkills: false` or `syncClaudeAiPlugins: false`.

*Does editing a synced skill file change my account?*
It does not. For files in the synced account-skills folder, the Write and Edit results say that the change is not saved to your account and tell how to save it.

*Which plugins does `ListPlugins` show?*
It lists those enabled on your claude.ai account. Plugins installed locally with `/plugin` are not what it lists, and the tool's description was improved so that Claude knows the difference.